Trimming the deployment manifest of a parking-garage complaint sorter, a developer wonders which of five Claude sign-in variables can go. The service uses Workload Identity Federation (WIF), where the Anthropic SDK trades an identity provider's JWT for a short-lived token under a federation rule.

Neither `ANTHROPIC_SERVICE_ACCOUNT_ID` nor `ANTHROPIC_WORKSPACE_ID` is needed to switch on the direct environment-variable path. Activation depends only on the rule ID, the organization ID and one identity token variable.

Whether the workspace variable can be removed depends on the rule. It is required when the rule is enabled for all workspaces or for more than one, and optional when the rule is bound to a single workspace. The service account variable is always optional, but any value kept there must be the `svac_...` ID of the rule's target service account.

```bash
export ANTHROPIC_WORKSPACE_ID="wrkspc_..."   # keep for a multi-workspace rule
unset ANTHROPIC_SERVICE_ACCOUNT_ID           # optional
```